Custom connectors that point at a tunnel's domain are the first things to go when a Claude Enterprise MCP tunnel is removed. If three connectors use that domain, all three are removed before anyone stops the tunnel stack. The task belongs to an Owner (Owner or Primary Owner), who does it in claude.ai under **Organization settings > Connectors**.